**Q: Setting aside search and canvases, what else does the Slack connector give Claude to work with?**

Four tools remain once the search and canvas tools are set aside. Three of them are read tools: `slack_read_channel` for a channel, `slack_read_thread` for a thread, and `slack_read_user_profile` for a user's profile. The fourth is `slack_send_message`, the tool for sending messages in Slack. Together with the four search tools and three canvas tools, these bring the total on the Slack connector's Claude marketplace listing to 11.